**OpenTelemetry for Haiku, Fable and Mythos too? I thought it was Opus and Sonnet only.**

*Most of our traffic is on claude-haiku-5-5, and one team is trying claude-mythos-preview.*

Tracing isn't limited to Opus and Sonnet, and both of your models are on the supported list. OpenTelemetry tracing in the Anthropic SDK, which has stable status, covers nine models across these three families:

- **Haiku:** `claude-haiku-5-5` and `claude-haiku-4-5-20251001`
- **Fable:** `claude-fable-5-2`, `claude-fable-5-1` and `claude-fable-5`
- **Mythos:** `claude-mythos-5-2`, `claude-mythos-5-1`, `claude-mythos-5` and `claude-mythos-preview`

For requests to any of them, the SDK can emit one span per request that it sends, and your application's OpenTelemetry exporter forwards the spans to your observability platform.